Declan is cleaning up after a finished project at a design agency. He tries to tear down the record of an identity provider that the agency's Anthropic organization no longer needs, and Terraform refuses.

The cause is `deletion_protection`, an optional boolean on the `anthropic_federation_issuer` resource of the Anthropic Terraform provider (public beta). It defaults to `true`, and while it is `true` Terraform refuses to destroy or replace the federation issuer, an action that archives the issuer.

Removal takes two steps in order. First he sets the argument to `false` and applies that change:

```terraform
resource "anthropic_federation_issuer" "example_federation_issuer" {
  issuer_url          = "https://token.actions.githubusercontent.com"
  name                = "github-actions"
  deletion_protection = false
}
```

Only after that apply can he destroy or replace the issuer. Once it is archived, all rules that reference it reject token exchange.